**So a check from `k12-check-for-understanding` targets one piece of a standard instead of the whole thing? And if so, how is the piece chosen?**

That's correct. Step 3 of the `k12-check-for-understanding` skill scopes the check to one learning component, meaning one of the several separable ideas a standard holds, on the reasoning that scoping to one gives more actionable signal. Claude is told to review every learning component returned in Step 2, if any are available, and select the most assessable. The skill defines that as a genuine decision point in student understanding, probeable with 1–3 items, that separates students at different levels of understanding.